# How to make a self-hosted Claude Code runner trust a private CA

This procedure is for operators of Claude Code self-hosted environments (public beta, Team and Enterprise plans) whose sessions use Anthropic-managed git, meaning that clones, fetches and pushes go through Anthropic. It covers the case where git on the runner must trust a private certificate authority (CA), such as the one a TLS-inspecting proxy signs with.

**1. Check the runner version.** The runner treats `GIT_SSL_CAINFO` and `GIT_SSL_NO_VERIFY` specially when you set one of them in its environment and its sessions use Anthropic-managed git. That handling needs Claude Code v2.1.283 or later on the runner.

**2. Pick one of the two approaches that work.** You can add the CA to the runner host's system certificate store, after which git trusts it with neither variable set. Alternatively, put your CAs in a PEM file and point to it:

```bash
GIT_SSL_CAINFO=/etc/ssl/corp-ca.pem
```

**3. Don't rely on `GIT_SSL_NO_VERIFY`.** Behind a re-signing proxy it won't get sessions started. The runner's own clone through Anthropic-managed git verifies certificates even with the variable set, and it keeps failing until git trusts your CA by one of the two routes in step 2.

**4. If you chose `GIT_SSL_CAINFO`, meet the file requirements.** The runner writes a certificate file for each session and checks Anthropic-managed git against it. Building that file takes two inputs:

- A system CA bundle on the runner host, at `/etc/ssl/certs/ca-certificates.crt` or `/etc/pki/tls/certs/ca-bundle.crt`.
- Your own file, which must be readable by the runner's user, contain PEM `CERTIFICATE` blocks, and be no larger than 1 MiB.